**Where exactly is the text inside a Managed Agents `event_delta`? I'm writing the parser by hand.**

It sits at `delta.content.text`. When you preview `agent.message` on a Claude Managed Agents (beta) stream, an `event_start` comes first, and `event_delta` events with incremental text follow it:

```json
{
  "type": "event_delta",
  "event_id": "sevt_01abc...",
  "delta": {
    "type": "content_delta",
    "index": 0,
    "content": {
      "type": "text",
      "text": "Here is the summary"
    }
  }
}
```

Two fields tell you where the fragment belongs. `event_id` identifies the message being extended, and `delta.index` identifies which content block of that message gets the text. In this example, the fragment extends block 0 of event `sevt_01abc...`. Key your parser's buffer on both values.